**Q: A partner company wants to continue conversations that we began on Claude Sonnet 5.6, using their own Anthropic account. Can we hand over transcripts with the reasoning included?**

The thinking blocks won't work for them unless their account is linked to yours. A thinking block is the part of a response that holds the model's reasoning, and those produced by Claude Sonnet 5.6 or Claude Opus 5.6 work only in the account that produced them or in an account linked to it.

Model choice is a second, separate limit. Thinking blocks from either 5.6 model don't carry to earlier models. Even inside your own account, continuing a Sonnet 5.6 conversation on Claude Sonnet 5.5, or an Opus 5.6 conversation on Claude Opus 5.5, leaves those blocks behind.